Key material rotation is supported for a customer-managed key (CMEK), the key in your own key management service that Anthropic uses to encrypt a workspace's data. As long as the rotation happens within the same key, you change nothing in the Claude Console. Switching to a different key is not rotation: attaching a key is permanent, so on Claude Platform a different key needs a new workspace.